Carrying a conversation with Claude across several turns in Go involves holding the history in a slice of `anthropic.MessageParam` and passing all of it to each `client.Messages.New` call. User turns are built with `anthropic.NewUserMessage(anthropic.NewTextBlock(...))`. Claude's own replies enter the history through the Anthropic Go SDK's `ToParam()` method on the returned message.

```go
messages := []anthropic.MessageParam{
	anthropic.NewUserMessage(anthropic.NewTextBlock("What is my first name?")),
}
message, err := client.Messages.New(context.TODO(), anthropic.MessageNewParams{
	Model:     anthropic.ModelClaudeOpus5_6,
	Messages:  messages,
	MaxTokens: 1024,
})
if err != nil {
	panic(err)
}
messages = append(messages, message.ToParam())
```